An agency intern, Sofia, keeps getting images that no longer resemble the creator's casual selfie, though the room is meant to stay the same. Her supervisor suggests looking at the first words of her prompts.

The QuickDesign skill, part of the quickdesign plugin in anthropics/claude-plugins-community, keeps a verb library for this in its avatar reference. It lists compose-style triggers, openings that lead `nano-banana-2` to render a new image instead of modifying the supplied photo. For UGC (user-generated content) work they should be avoided unless the setting changes:

```
Compose a vertical 9:16 frame...
Generate a UGC creator selfie video frame...
Create an image of...
Render a scene where...
Produce a photo-realistic...
Build a composition...
```

Since Sofia's setting stays fixed, none of these fits. The library's default is an edit-style opening such as "Edit @Image1 to add...", where `@Image1` is the creator's selfie.